A developer at an online furniture marketplace has two requests on her desk: a chat helper for buyers inside the app, and an assistant for the independent sellers who manage their shops there. She would rather start from working code than from a blank file.

Claude for commerce fits both requests. It is an open-source blueprint for building two commerce agents on Claude, and it lives in the GitHub repository at https://github.com/anthropics/commerce-agents, along with setup instructions and safety documentation. The shopping agent is the one that customers use inside your app. The merchant agent serves the people running the store, who can be the business's own operations staff or, as in her case, the sellers on its platform.

She should plan to fork the repository and adapt it. Claude for commerce is a reference implementation, and it is neither a supported product nor a hosted service.